# Code review: a team setup script for Claude Code on Microsoft Foundry

A teammate submitted these lines from a Bash script that prepares the Claude Code CLI to use Microsoft Foundry. The team's resource is named `acme-dev-foundry`, and its Sonnet deployment is named `claude-sonnet-5`.

```bash
export ANTHROPIC_FOUNDRY_RESOURCE=your-resource-name
export ANTHROPIC_DEFAULT_SONNET_MODEL='sonnet-team'
```

**Line 1: blocking.** The value `your-resource-name` is a placeholder left over from a template. Claude Code assembles its Foundry endpoint URL out of `ANTHROPIC_FOUNDRY_RESOURCE`, so this script aims every request at a nonexistent host. The symptom to associate with this mistake is repeated connection errors on the first prompt. When someone reports those errors, verify that this variable contains the actual resource name.

**Line 2: blocking.** The variable pins the Sonnet model to a deployment name, but the resource has no deployment called `sonnet-team`. An error such as `There's an issue with the selected model` can come from this situation, in which the model name Claude Code sends matches nothing deployed in the Foundry resource. We could create the missing deployment or point the pin at one that exists. Since `claude-sonnet-5` is already deployed, changing the pin is the smaller edit.

**Suggested revision:**

```bash
export ANTHROPIC_FOUNDRY_RESOURCE=acme-dev-foundry
export ANTHROPIC_DEFAULT_SONNET_MODEL='claude-sonnet-5'
```

**Verification.** Microsoft Foundry has no interactive setup wizard in Claude Code, which reads these values from the environment. After applying the revision, start `claude`, run `/status`, and confirm that the API provider line shows `Microsoft Foundry` with `acme-dev-foundry`.